Before adding anything to his setup, a hobbyist who builds small tools on weekends likes to know exactly what a download contains. He has found Ampolletta, the GLP Labs plugin in the Claude marketplace whose listing promises to keep Claude's usage limits always in view in plain words, and he wants to see its contents first. The Ampolletta page answers this under the heading "What's included." Only one component appears there, a file named `register.tsx`, and it is labeled as a Hook. With that list in front of him, he knows that Ampolletta from GLP Labs consists of the one hook, `register.tsx`, and he can decide whether to press Add to Claude.